# Code review: disabling Claude Code artifacts in a repository

A pull request sets out to stop Claude Code from publishing artifacts (interactive pages on claude.ai) in sessions for one project. It changes `.claude/settings.json`:

```json
{
  "disableArtifact": true,
  "permissions": {
    "deny": ["WebFetch(domain:claude.ai)"]
  }
}
```

The description adds: "Anyone who wants artifacts can put `"enableArtifact": true` in `.claude/settings.local.json`."

**Comment 1, on `disableArtifact`.** This key turns artifacts off but is deprecated. Please use `"enableArtifact": false`. In a project's `.claude/settings.json` or `.claude/settings.local.json`, that value disables artifacts for sessions that load the file. Claude Code honors the key in project and local settings from v2.1.242 on.

**Comment 2, on the `WebFetch` rule.** `WebFetch(domain:claude.ai)` in `deny` or `ask` restricts artifact reads. The permission rule that turns artifacts off is `Artifact` in `permissions.deny`. Keep the `WebFetch` rule only if limiting reads is also a goal.

**Comment 3, on the description.** The opt-in it promises doesn't work, because `"enableArtifact": true` in either the project file or the local file doesn't turn artifacts back on.

**Comment 4, on scope.** If only some of us want artifacts off, each person can do it individually, regardless of the organization's setting: turn off the **Artifacts** row in `/config` (it writes `"enableArtifact": false` to user settings), set that key in a settings file, set `CLAUDE_CODE_DISABLE_ARTIFACT=1`, or deny `Artifact`.

Suggested revision if the project-wide switch stays:

```json
{
  "enableArtifact": false
}
```